To turn a PDF into a Word, PowerPoint or Excel file from Claude Desktop, the matching tools are `pdf_convert_to_word`, `pdf_convert_to_powerpoint` and `pdf_convert_to_excel`. When the desired output is text or JSON, the tools are `pdf_to_text` and `pdf_to_json`. All five PDF-to-other-format converters work through the Avanquest PDF API and belong to the Avanquest PDF API Extension, an MCP (Model Context Protocol) server listed among the Claude marketplace plugins.